**Q: When my auto mode rules in Claude Code conflict, which one wins? Can an `allow` entry punch a hole in `hard_deny`?**

It can't. Inside the auto mode classifier, precedence works in four tiers:

1. `hard_deny` rules block first. User intent and `allow` exceptions don't apply to them.
2. `soft_deny` rules block next. User intent and `allow` exceptions can override these.
3. `allow` rules then override matching `soft_deny` rules as exceptions.
4. Explicit user intent overrides the remaining soft blocks, which requires that the user's message directly and specifically describes the exact action Claude is about to take.

An action that needs exceptions therefore belongs in `autoMode.soft_deny`, and an action that should be blocked even on request belongs in `autoMode.hard_deny`.